Spending figures and organization details are different kinds of data, and Anthropic gave each its own programmatic route on August 18, 2025. An administrator on the Claude Platform who wanted code to monitor the organization's usage and cost data could turn to the newly released Usage and Cost API. For information about the organization itself, the route was a new endpoint added to the Admin API.